Letting admins or owners reach the IP allowlist settings from any address means a compromised session could be used to alter the list remotely, so a record of changes is useful. Claude Platform and Claude Enterprise organizations get one for this beta feature if they have set up the Compliance API. Changes to the allowlist are then recorded, ready for audit, in that API's Activity Feed.